An existing sign-in connection is left exactly as it was when its user signs in with Claude again without offline access. The connection is the lasting link between an app and the user's Claude account, part of a beta feature, and its tokens are those from the sign-in that approved offline access plus those from every refresh. For sign-ins that ask only for sign-in scopes, a later sign-in lacking offline access changes neither the connection nor those tokens.